`count_tokens` on the Claude API keeps no state between calls, so it has no earlier version of a file to compare against. Finding the token difference between two versions therefore takes two requests to `POST /v1/messages/count_tokens`, one for each version, followed by a subtraction in the caller's own code. Take `input_tokens` from both responses and subtract the old value from the new one. Counts are model-specific, so both requests should name the model ID that will be used for inference.